**To keep requests lean, can I add the wait tool only when the first slow job starts and withdraw it afterward?**

Declare it in `tools` on the first request instead. The wait tool is the part of async tools on the Claude Messages API that Claude calls when it has nothing else to do until a result arrives. Adding it later changes `tools`, and that invalidates the prompt cache.

Withdrawing it is riskier. With mid-conversation tool changes, the wait tool must be available after the last message in any request that has a running result (`status: "running"`) or a late result (a later `tool_result` for the same call). Otherwise, the request returns a 400 error. A late result in the request triggers the rule even when the job is done.